**Q: My Claude agent has tools for making changes to our system, and that's all. Claude is smart, so can't it work out the rest without tools for looking around?**

It can't, because Claude has no inherent knowledge of your specific environment. An agent needs tools that let it read from the system it works with and understand that system's current state. The quality of this context gathering directly affects how well the agent performs.

Add tools for observing alongside the ones for acting. Claude Code, for instance, reads existing files and runs tests to learn about a codebase. Computer Use receives a screenshot from each tool call when it tests a web application, so it can see the current state of the interface.